An infrastructure administrator, Owen, receives a ticket asking for a shared cache and for routing that pins each user to one machine. The reason given is a tool that asks users two questions in a row before it finishes.

For an ephemeral tool, one that accumulates no server-side state, Model Context Protocol SEP-2322 (Multi Round-Trip Requests, Final, created 2026-02-03) is designed to need neither shared storage nor stateful load balancing. In its Azure DevOps example, the server holds no in-memory or persisted state across two rounds of elicitation, which is asking the user for input. The accumulated context travels through the client in `requestState`, a string that the server issues and the client returns uninterpreted with its retry. Any server instance can handle any individual round.

Owen asks the developers to carry earlier answers in `requestState`. The approach is a breaking change from earlier server-initiated requests, and the current MCP specification is authoritative.